**Can I preview how small my conversation will get by counting tokens with `compaction` set?**

No. The Claude token counting endpoint ignores the `compaction` parameter used for on-demand compaction (beta, header `compact-2026-09-04`), so adding it won't give you a post-summary figure. The endpoint is still useful for sizing your current messages when deciding whether it's time to compact.

There is one case where the parameter has an effect. If `compaction` is set and `messages` contain an async tool's `tool_result` block with `status: "running"`, the token counting request returns a 400 error, the same one a compaction request gets. That holds while the block remains in `messages`, even after the tool has finished.